**Questions and answers on the Parameter Fixation Strategy's examples**

*Where does the strategy come from?*
"Skill 4: Parameter Fixation Strategy" is a reference file of the scientific-problem-selection skill in the Bio-Research plugin, published in Anthropic's knowledge-work-plugins GitHub repository. It helps scientists choose strategically which parameters of a project (defining choices such as system, method or application) stay fixed and which remain flexible.

*What does it tell a scientist who is committed to a technology?*
Its case study on engineering a T cell to supply GLP-1 (glucagon-like peptide-1) covers this situation. A trainee in an immunology or cell engineering lab can keep the engineered T cell fixed and let the application float. The skill then regards GLP-1 as a suboptimal target, since it makes no use of what T cells naturally do. It points to local-acting peptides, namely cytokines, chemokines and growth factors, for oncology, autoimmunity or regeneration.

*Is fixing the T cell the correct answer to that case?*
It is one of two. The other is to fix GLP-1 delivery and let the solution change. The skill holds that the choice turns on the scientist's interests and the lab's expertise, and that either route can produce a great project, though not the same project.

*Does it give a case where an unwanted limitation proved productive?*
Phase 4 cites Illumina's next-generation sequencing, which produces many short reads. Those reads initially seemed inferior to long ones. In the skill's account, working within that constraint led to assembly algorithms, to applications such as RNA-seq, ChIP-seq and ATAC-seq, and to unexpected uses like studying protein folding via sequencing.